A veterinary clinic manager, Joanne, can explain in plain English how she wants appointment follow-ups handled, but she has no idea how to turn that explanation into the file format Claude expects.

The skill-creator skill covers this gap, according to Anthropic's Complete Guide to Building Skills for Claude. When creating skills, it does three things. It generates a skill from a natural language description, so Joanne can start from her own words. It produces a properly formatted SKILL.md, the file that defines a skill, complete with frontmatter. And it suggests trigger phrases and structure for the skill.

Joanne fills in the guide's prompt, "Use the skill-creator skill to help me build a skill for [your use case]", with follow-ups after clinic visits, describes her process, and then reviews the SKILL.md and trigger phrases that it proposes.